# Worked example: switching Claude Code to Amazon Bedrock through a gateway

Priya has working AWS credentials in a profile called `myprofile`, and her company reaches Amazon Bedrock through a gateway. She configures Claude Code by hand.

The switch itself is a single environment variable. In Bash or Zsh:

```bash
export CLAUDE_CODE_USE_BEDROCK=1
export AWS_REGION=us-east-1
```

On her Windows machine, PowerShell takes the same values:

```powershell
$env:CLAUDE_CODE_USE_BEDROCK = "1"
$env:AWS_REGION = "us-east-1"
```

She includes `AWS_REGION` because her profile has no region. The variable is needed only in that case or to override a region the profile already sets.

Next comes the gateway. The optional `ANTHROPIC_BEDROCK_BASE_URL` variable overrides the Bedrock endpoint URL for custom endpoints or gateways. A value has this form, and Priya substitutes her gateway's address:

```bash
export ANTHROPIC_BEDROCK_BASE_URL=https://bedrock-runtime.us-east-1.amazonaws.com
```

Priya does not want `AWS_PROFILE` to leak to the other processes she starts from the same shell. She places it in a Claude Code settings file instead of exporting it:

```json
{
  "env": {
    "AWS_PROFILE": "myprofile"
  }
}
```

Once `claude` is running, two differences stand out. The WebSearch tool is not available on Amazon Bedrock, so she cannot rely on it in these sessions. The `/logout` command is unavailable as well, since AWS credentials handle authentication.